**My parser crashes on `content[0]` after a server timeout. Why?**

*I've always assumed a Claude response has at least one block. We just enabled Resumable Messages.*

That assumption doesn't hold with the Resumable Messages beta (header `resumption-2026-10-08`). When a response stops at `max_tokens` or at the server timeout, `content` holds only the blocks that were completed. If the stop arrived while the first block was still being written, no block completed and the list is empty, so indexing position 0 fails. Loop over the list instead, as in this Python snippet on the parsed JSON:

```python
for block in response["content"]:
    print(block["type"])
```

Every block that the loop visits is complete, and an empty list produces no iterations.